Fever Event Discovery is a plugin listed in the Claude marketplace. A person can add it to Claude in order to discover and explore live entertainment experiences through Fever, and its reach is described as worldwide. The listing sums up the plugin with the tagline "Discover live entertainment events worldwide" and offers an "Add to Claude" link.